Lucid is a plugin listed in the Claude marketplace at claude.com/marketplace/plugins/lucid, where an "Add to Claude" button is offered. Its listing describes it in one line: "Create diagrams, flowcharts, process maps, and whiteboards your team can edit in Lucidchart and Lucidspark". The plugin is therefore aimed at four kinds of visual work, and the results remain open to editing by a team in those two Lucid products.